Sites that require a key are off limits to some of the custom widgets that Claude makes in Claude for iOS, a beta feature for Pro, Max, and Ultra subscribers. A self-added connector, meaning a connected app, can cause trouble too. Renaming that connector to something short and plain, then retrying, is the remedy when the widget's card says it "Can't reach" the connector.